**An alias ARN is still an ARN. Will that work for default encryption on our EFS bucket?**

No. For customer-owned storage on Amazon S3 in Enterprise Frontier Safeguards (EFS, in beta), the bucket's default encryption has to identify the KMS key by the key's own ARN. **Test setup**, the check you run from the Claude Console's **Connect storage** dialog, fails for each of these three alternatives:

- an alias name
- an alias ARN
- a bare key ID

This mostly matters when you create the bucket with your own tooling, because the setup file from the Console already names the key by its key ARN.